**`claudeMd` and the security approval dialog**

`claudeMd` is the managed CLAUDE.md in Claude Code's server-managed settings. Claude Code 2.1.260 (September 3, 2026) changed server-managed settings so that `claudeMd` no longer triggered the security approval dialog. The exemption did not extend to four other kinds of settings, which still required approval: hooks, shell-command settings, sandbox settings and unsafe `env` settings.